# ASCII Pets and GIF Pets Compared

The claude-desktop-buddy firmware, which runs Anthropic's example desk pet for the Claude desktop apps, has two display modes. ASCII pets are included in the firmware. GIF pets are custom characters supplied as a character pack, a folder holding `manifest.json` and GIF files.

| | ASCII pet | GIF pet |
| --- | --- | --- |
| Selection | eighteen included pets | any character pack |
| How to choose | Menu → "next pet", with a counter | drag the folder onto the drop target in the Hardware Buddy window |
| Animation | seven animations per pet | one filename or an array per state |

Both kinds cover the same seven names: sleep, idle, busy, attention, celebrate, dizzy and heart. An ASCII choice persists to NVS (non-volatile storage).

A GIF pack allows more than one clip per state. Listing several files makes them rotate, with each loop-end advancing to the next one:

```json
"idle": ["idle_0.gif", "idle_1.gif", "idle_2.gif"]
```

That pattern suits an idle activity carousel, which keeps the home screen from looping a single clip forever.

Switching to a GIF pet happens live. When a folder is dropped in the Hardware Buddy window of the Claude desktop app, the app streams it over BLE (Bluetooth Low Energy) and the stick changes to GIF mode. Going back to ASCII mode is done with Settings → delete char.

A second delivery route exists for people revising a character repeatedly. Running `tools/flash_character.py characters/bufo` stages the pack into `data/` and runs `pio run -t uploadfs` over USB, avoiding the BLE round-trip.